**Four commands for an expired certificate in a cluster**

Create, wait, read, delete: these four actions renew a Claude Enterprise MCP tunnel's server certificate on Helm, provided the setup component issued it. A certificate you issue yourself is renewed separately.

```bash
kubectl -n mcp-tunnel create job renew-now --from=cronjob/mcp-tunnel-cert-renew
kubectl -n mcp-tunnel wait --for=condition=complete job/renew-now --timeout=120s
kubectl -n mcp-tunnel logs job/renew-now
kubectl -n mcp-tunnel delete job renew-now
```

Installs under a different name swap it in for `mcp-tunnel`. The temporary `renew-now` Job is built from the CronJob `mcp-tunnel-cert-renew`.